Before letting an AI tool commit to his game studio's repository, Kenji wants to predict where its changes will land. His team asks for help from bug reports, from active reviews and sometimes from old discussions that were closed weeks ago.

Claude Code Action chooses the branch according to where it was triggered, and its documentation gives three cases. Triggered on an issue, Claude always creates a new branch for the work. Triggered on an open pull request, Claude always pushes directly to that pull request's existing branch. Triggered on a closed pull request, Claude creates a new branch, because the original is no longer active. Kenji can tell his team that a request on a live pull request changes its branch in place, while issues and closed pull requests produce fresh branches.